# On-call reference card: symptoms of Claude IP allowlisting

IP allowlisting is a beta feature for Claude Platform and Claude Enterprise organizations that denies covered requests from addresses outside a list of IP ranges. Match the report to its explanation.

**"The browser shows 'Your current network can't access this organization'."**
A person is connecting from a disallowed address, and this page is what people see.

**"Messages API calls return 403 `permission_error`."**
If the message is `Your IP address isn't in this organization's allowed range.`, the request came from outside the list. API requests to covered endpoints are rejected in that case.

**"Claude Code prints that same 403 message."**
A Claude Enterprise allowlist covers Claude Code for users signed in with their Claude account. Note that the user's Claude Code cloud scheduled tasks go on starting runs, on schedule or on GitHub events, with no time limit.

**"Chat works in the office, but Cowork doesn't."**
In Claude Enterprise, check how the proxy sends out `bridge.claudeusercontent.com`. Cowork, Claude in Chrome, Remote Tools, and work across apps in the Office add-ins use that host. When its outbound address differs from the one for `claude.ai` and `api.anthropic.com`, add it to the list.

**"The admin is blocked too."**
This is expected, since organization admins and Claude Enterprise owners get no exemption. If the optional way back in was set up, they can reach the allowlist settings and nothing more.

**"An agent's network traffic wasn't filtered."**
That is by design on Claude Platform. Requests to the Agents, Sessions, Environments, Vaults, and Memory stores endpoints are checked, with an API key or a Workload Identity Federation token. The agents themselves and networking in the Claude Managed Agents runtime are out of scope.